The `defer_loading` setting on a Claude API tool works with tool search so that a rarely used definition loads only when needed. Tools declared this way at the start of a conversation stay valid as it continues. Trimming input by editing `system` or `tools` partway through behaves differently: the prompt cache restarts, and on models that run the preserved-thinking check, which compares the conversation as sent, thinking blocks in the history become invalid. Tool search pays once schemas run past roughly 10K tokens; below that, the search step is overhead.